**How an AI security server checks signatures on Inference hooks requests**

Every request that reaches an AI security server from Claude Enterprise Inference hooks, the connection test included, has a signature for the server to verify. The value needed for that verification is generated at the first save of the endpoint and displayed exactly once. Someone who moves past that display without copying it cannot look it up again and can only rotate it, so it belongs in secure storage immediately. This value is the webhook signing secret.